`Anthropic.Foundry` 0.6.0, published on 2026-05-05, extended the client in the Anthropic C# SDK's Foundry package with three authentication features. These were Workload Identity Federation, interactive OAuth and auth profiles. All three were added together as a single client feature in that release, so 0.6.0 is the version where each of them first appeared in the package.